A Google Cloud KMS key is identified to the Anthropic Terraform provider by one value, its full resource name. The Google Cloud block of the external key config has no other field, unlike the AWS and Azure blocks, which each have several. The value goes in `key_name`, under `provider_config.gcp` of the `anthropic_external_key` resource, and for a Google Cloud key it can never be changed.

```terraform
resource "anthropic_external_key" "example_external_key" {
  provider_config = {
    gcp = {
      key_name = "<key_name>"
    }
  }
}
```